**Flagging unfinished setup in a regulatory digest**

A regulatory feed check can run before its setup is complete, leaving a required setting blank or still marked `[PLACEHOLDER]`. In that situation the output should name the particular gap instead of giving a generic warning, and once the relevant settings are filled in it should not mention configuration at all. These instructions to Claude cover the watchlist, materiality threshold and feed configuration stored in `~/.claude/plugins/config/claude-for-legal/regulatory-legal/CLAUDE.md`. They come from `reg-feed-watcher`, a skill in the regulatory-legal plugin of Anthropic's claude-for-legal GitHub repository.